**Q: How widely is a Claude prompt cache entry shared? If another company happens to send the same public document I do, do I get their warm cache?**

You don't. Claude prompt caches are never shared across organizations, on any platform. Within an organization, the boundary depends on where you call the model:

- **Per workspace:** the Claude API, Claude Platform on AWS, and Microsoft Foundry.
- **Per organization:** Amazon Bedrock and Google Cloud.

The workspace scope is the narrower one. On the Claude API, for instance, two workspaces in the same organization that send byte-identical prompts each write and read their own entry. Claude Platform on AWS follows the workspace rule even though Amazon Bedrock, also on AWS, follows the organization rule.